**Q: I usually build downside and upside cases as separate workbooks, which gets messy. How does Anthropic's dcf-model skill handle multiple cases and switch between them?**

The `dcf-model` skill in the financial-services repository has Claude create a separate block for each of the Bear, Base and Bull cases. Within a block, assumptions run horizontally across the projection years. An IF formula picks the active case:

```
=IF($B$6=1,[Bear cell],IF($B$6=2,[Base cell],[Bull cell]))
```

With this pattern, a 1 in `$B$6` returns the Bear cell, a 2 returns the Base cell, and any other value returns the Bull cell. The skill also tells Claude to verify that these formulas reference the correct scenario block cells in the Discounted Cash Flow model.